**Claude Desktop login retries after a key is refused**

Claude Desktop keeps trying to log in to a remote machine that refuses the user's SSH key for as long as a task still runs on that machine. The task belongs to an SSH session, in which Claude Code runs remotely. Every one of these tries is recorded as a failed login in the SSH server's log, so a refused key combined with a running task produces repeated failure entries.